**Immediate review of adverse events and advice on continuing a study**

Recommendations about whether a study can safely continue draw on participant data at two levels, individual and cumulative, according to the clinical trial protocol template in the clinical-trial-protocol skill of Anthropic's anthropics/healthcare repository. The same person who makes those recommendations looks at adverse events right after they happen or are reported and follows each one until it resolves. In the template this person is the Independent Safety Monitor (ISM), whose primary responsibility is timely, independent safety monitoring.